**Keeping two Claude prompts independent for a comparison**

A comparison of two prompts needs the second answer to be produced without sight of the first. In Claude, that means opening a separate new chat for each, and switching memory off for just that chat ahead of the first message whenever it is enabled. With both answers in hand, count what appears in both and look for considerations that surfaced only when Claude was given a goal in place of instructions. This procedure is how Claude Academy's beta course AI Fluency for Scientists tests a steps prompt against an outcome prompt.